**Q: How does an eval of a Claude app earn credibility? More test cases? A longer rubric?**

It earns credibility through review by the person who will rely on it. An eval has input examples, a way to run the app on them, and a way to grade each output. Two of those parts need a sign-off: the inputs and the grading method. That person should look at the inputs and agree that these are the cases they care about, then look at the grades and agree that they measure the right thing. Forty plausible-looking inputs and a sensible-looking rubric that were never shown to them produce an eval nobody trusts. Treat the two sign-offs as the product of the work.